**Visiting a website from a doc you can only view in Claude Docs**

Following a web link by keyboard in a view-only doc takes more than one press in Claude Docs. Tab to the link and hit Return (Enter on Windows), and the site's address is displayed with open and copy buttons rather than the site loading. Check where focus landed: if it's on "Full URL," tap the Right arrow once. A further Return on the button named "Open link" loads the website in a new tab.